Enabling outbound web identity federation in an AWS account makes a value available on the **IAM > Account settings** page that Claude Workload Identity Federation (WIF) setup needs next. The value belongs to that account alone, so it should be copied from the account whose workloads will call the Claude API and entered when registering the federation issuer with Anthropic. It looks like `https://<uuid>.tokens.sts.global.api.aws` and appears under the label **Get Token Issuer URL**. This is the account's STS issuer URL.